Picture an inventory tool that returns a stock count, with the application appending "next, draft a reorder note" to the same text. That appended line sits in a spot Claude does not automatically trust, because its training has it regard commands found in a tool's output as possibly coming from a third party. The rule on the Claude API follows from this: the `tool_result` content holds the stock count and nothing more, while the request for a reorder note is sent outside that block.